# How to open, re-range, and regenerate your Claude monthly recap

The monthly recap is Claude's summary of your own usage. These steps apply to Free, Pro, Max, and Ultra plans with memory turned on. Team and Enterprise plans do not have the recap, and the rollout is gradual, so check back later if you don't see it.

**On the web or Claude Desktop**

1. Open Claude.
2. Go to **Settings > Wellbeing**.
3. Under **Reflect**, select "View."

If you have the older Settings layout, go to **Settings > Reflect** instead.

**On Claude for iOS or Android**

1. Tap the menu button at the top left.
2. Tap your picture or initials at the bottom of the menu, which opens Settings.
3. Tap "Reflect."

**Choosing a time range**

The recap loads for the past month unless you pick something else. Click the "Past month" dropdown at the top to switch to the past 3 months, the past 6 months, or the past year. Every range ends with the last full month, so the month in progress is normally not covered. There is one exception: if you had no activity last month, "Past month" shows this month so far.

**Regenerating**

Next to the dropdown is a refresh icon. Clicking it regenerates the recap for whichever range is currently selected. You do not need it in order to see a recap on a second device, because Claude saves your recap and you normally get the same one for a given period on all your devices.